# Test plan: where each check runs in a Claude-powered quiz app

The app under test uses Claude Sonnet 5 through Claude for Foundation Models, a beta Swift package for Apple's OS 27 betas. It ships with App Attest, Apple's proof that an installation is a genuine build, so it contains no API key and has no proxy behind it. Free users get a limited number of questions per day.

## Build configuration

The Simulator can't perform App Attest, so the credential depends on the run target:

```swift
#if targetEnvironment(simulator)
let model = ClaudeLanguageModel(
  name: .sonnet5,
  auth: .apiKey(ProcessInfo.processInfo.environment["ANTHROPIC_API_KEY"] ?? "")
)
#else
let model = ClaudeLanguageModel(
  name: .sonnet5,
  auth: .appAttest(clientID: "clid_...")
)
#endif
```

## Checks

1. **Prompts and screens, in the Simulator.** Iterate with `.apiKey`. A pass here shows nothing about App Attest, since that path never ran.
2. **Authentication, on a physical device.** Run the `.appAttest` branch on hardware that has a Secure Enclave. Hardware without one can't attest and isn't a valid test target.
3. **Endpoint.** Confirm that device builds send requests to the Claude API at `api.anthropic.com`, the only destination where App Attest authentication is available. The initializer's default `baseURL` is `https://api.anthropic.com`, so leave it unchanged.
4. **Daily question limit.** Test this as ordinary app logic. App Attest tokens say which app is calling and carry no end-user identity, so the limit can't be derived from them and must be enforced by the app.
5. **Release build.** Verify that `.apiKey` is absent. It is meant for development alone, because a key in a shipped app can be extracted and used at your expense.